The `.claude/skills` directory of a project is where a Claude Code verification skill gets checked in so that the whole team inherits it. A verification skill runs the tests, reads the diff, confirms that no test was weakened, and reports pass or fail. Once it is in `.claude/skills`, everyone's work is checked the same way, automatically, and nobody has to remember to ask.